**RTMS bot and Meeting SDK bot: visibility, interaction, recording**

An RTMS (Real-Time Media Streams) bot is, according to the comparison in the Zoom plugin of Anthropic's knowledge-work-plugins repository, an invisible read-only service. It cannot interact with the meeting and has no recording control. A Zoom Meeting SDK bot differs on all three points in the same comparison: it is a visible participant, it can send chat and reactions, and it has full recording control covering local, cloud and raw recording.